# Briefing: the "Claude Code Report" fixture in claude-code-action

Claude Code Action, kept in the GitHub repository anthropics/claude-code-action, is a general-purpose Claude Code action for GitHub pull requests and issues that can answer questions and implement code changes. The repository includes the file `test/fixtures/sample-turns-expected-output.md`, a test fixture that holds the expected Markdown "Claude Code Report" for a sample run.

**The values are sample data.** The path `/path/to/sample/file.py`, the repository `example-org/example-repo`, pull request 123, the token counts, the cost and the duration are all made up. They show where such values appear in the layout and say nothing about what a real run costs or how long it takes.

**The report has a fixed outer order.** It begins with a `## Claude Code Report` heading, followed by a "🚀 System Initialization" section that states how many tools were loaded:

```markdown
## Claude Code Report

## 🚀 System Initialization

**Available Tools:** 8 tools loaded
```

The turns of the run come next, separated by horizontal rules (`---`). A "✅ Final Result" section closes the report with a summary and one line for cost and duration:

```markdown
## ✅ Final Result

Successfully removed debug print statement from file and added review comment to document the change.

**Cost:** $0.0347 | **Duration:** 18.8s
```

**Tool calls share one layout.** Each call sits under a `### 🔧` heading that gives the tool name in backticks, and its parameters follow as a JSON code block. The fixture shows three tools: `Read`, `Edit` and `mcp__github__add_pull_request_review_comment`. A multi-line result goes in a code block under `**Result:**`, while one-line results appear inline after `**→**`. Every turn finishes with an italic line of the form "Token usage: N input, N output", such as `*Token usage: 150 input, 75 output*`.